Dmitri's team has confined Claude Code's file tools to their project folders, and now Claude can't open the shared test fixtures that live one level up. He is about to switch the whole restriction off for the sake of that one folder.

The restriction comes from `permissions.blockReadsOutsideWorkingDirectories` and `permissions.blockWritesOutsideWorkingDirectories` (the latter requires Claude Code v2.1.314 or later). Set to `true`, they make file tools refuse paths outside the working directories in every permission mode. To keep one outside directory reachable while either key is `true`, Dmitri adds it as a working directory and leaves the keys alone:

```bash
claude --add-dir ../fixtures
```

He can also run `/add-dir` during a session, or list the folder in `additionalDirectories` in a settings file for a persistent setup.